**Q: Before I show an HD toggle or a gallery layout, how can my app ask the Zoom Video SDK for Web what is supported?**

Use the video capability methods on Stream, the media object returned by `getMediaStream()` after joining. The API reference in the partner-built Zoom plugin lists six of them. Four answer with a boolean: `isSupportHDVideo()` for HD video, `isSupportMultipleVideos()` for multiple videos, `isSupportVirtualBackground()` for virtual backgrounds, and `isCapturingVideo()`, which tells you whether video is being captured. The other two return limits. `getVideoMaxQuality()` returns the maximum video quality as a `VideoQuality` enum value, and `getMaxRenderableVideos()` returns the maximum number of renderable videos as a number.

```typescript
const hd = stream.isSupportHDVideo();        // boolean
const best = stream.getVideoMaxQuality();    // VideoQuality
const max = stream.getMaxRenderableVideos(); // number
```